**I scaffolded a test plugin with `claude plugin init` and now Claude Code loads it constantly. How do I turn it off? And what is this "skills-dir" marketplace I never added?**

You have two options: delete the plugin's directory under `~/.claude/skills/`, or disable it from your shell using the ID that `claude plugin init` printed. For a plugin named `my-tool`:

```bash
claude plugin disable my-tool@skills-dir
```

As for `skills-dir`, it isn't a marketplace. In the ID `my-tool@skills-dir`, it fills the spot after the `@` where a marketplace name would go. It appears there because Claude Code loads this plugin from your skills directory and not from any marketplace.